**Middle-clicking a point or an element in the browser**

Clicking with the middle mouse button is one of the actions in the Claude Messages API's browser toolset. The click can be aimed at a viewport coordinate, meaning a point in the browser viewport, or at an element given by reference. A call that does this is a `"tool_use"` block of type `BrowserMiddleClickToolUseBlock`, with an `input` of type `BrowserMiddleClickInput` and `toolset_name` set to `"browser"`. The tool's name is:

```
name: "middle_click"
```